Why, a reporter covering legal aid wants to know, do people wait so long for free help from a university full of law students?

The README of Claude for Law School Clinics, a plugin published in Anthropic's anthropics/claude-for-legal repository, gives an explanation he can attribute. It says clinics are "structurally capacity-constrained." One supervising professor manages 5–10 students. Each of those students carries a handful of cases while also taking classes, and the students turn over every semester.

The README adds that administrative tasks take up hours that could go to advising clients, and it names four: intake write-up, first drafts, research starting points and status updates. The results it describes are long waitlists, limited caseloads and people who give up waiting. The plugin's stated response is to cut the time cost of the work around the lawyering.